**Wiping content without losing the audit trail**

Deleting a memory from a Claude Managed Agents memory store (beta) leaves its versions in place, so old text can remain in the history. Compliance workflows, including cleaning up leaked secrets or PII and carrying out user deletion requests, need that text gone while the trail of who acted, how and when stays intact. The operation built for this is redact, which works on historical versions but refuses a live memory's current head. In Python:

```python
client.beta.memory_stores.memory_versions.redact(
    version_id,
    memory_store_id=store.id,
)
```